**`bedrock-runtime` support for the `compaction` parameter**

`bedrock-runtime` on Amazon Bedrock offers on-demand compaction, where the `compaction` parameter asks Claude for a conversation summary, as a beta through the InvokeModel API. The beta, `compact-2026-09-04`, is sent in the request body. Supported models:

- Claude Fable 5.2, 5.1, 5
- Claude Mythos 5.2, 5.1
- Claude Opus 5.6, 5.5, 5, 4.8, 4.7, 4.6
- Claude Sonnet 5.6, 5.5, 5, 4.6
- Claude Haiku 5.5